Questions, web searches and attached files go to one mode and folder work goes to another in Claude Desktop releases older than version 4. Claude for Government users on those releases choose the mode before typing, either from tabs at the top of the sidebar beside Code or from within the message box. The first mode is Chat and the second is Cowork. Projects live on the Cowork tab when there is one, and an unselectable Cowork means the user doesn't have it on that computer.